**Choosing between the API and claude.ai for Claude Tag Bundle repositories**

A Claude Tag Bundle grants Claude GitHub repository access in the Slack locations where the Bundle is attached. An administrator can change that access in claude.ai or through the Claude Tag API, which is in beta and limited to Claude Enterprise organizations. Three questions settle the route.

**Is the Bundle one that the API can change?** Some Bundles accept changes only in claude.ai. For those, the API isn't an option, and every edit belongs in claude.ai.

**Is the change recurring or one-time?** The API's Bundle repositories endpoints offer two operations, getting a Bundle's repositories and updating them. They suit a version-controlled list, or a pipeline that grants and removes a team's repositories. A single adjustment is better made directly in claude.ai.

**Does the change add a repository?** Organizations with restricted changes can't add repositories to a Bundle. That category includes any organization storing data outside the US, so confirm the organization's status before building automation around additions.

The third question also applies to some removals. An `owner/*` entry such as `acme-labs/*` covers every repository that Claude's GitHub App reaches in that GitHub organization. Dropping one covered repository means replacing the wildcard with the names to keep, and this counts as adding those names. An organization with restricted changes therefore can't narrow the wildcard this way. An organization that can do so should note that the explicit names won't cover repositories that the GitHub App reaches later.